**Q: Designing a table to store Claude rate limit snapshots over time. What should identify a group? I was thinking a hash of the `models` array.**

That hash would break, because `models` changes when Anthropic moves a model from one group to another. Use the `id` inside the `group` object, the one with the `rlg_` prefix. In the Rate Limits API, a group keeps that `id` permanently, and it's identical in every organization and on every workspace override. That makes it the right key for matching entries across organizations or against a catalog you maintain. Don't confuse it with the entry's own top-level `id`, which differs for each organization and so isn't a stable key for the group either.